**What was StubHub actually looking for in a support model, and what made Claude stand out in its tests?**

Timothy Addison, Engineering Org Chief of Staff at StubHub, named three requirements in Anthropic's case study: "We needed an AI model that could understand complex customer requests, pull the right information from our internal systems instantly, and deliver resolutions that match our human agents' quality." The case study says two abilities set Claude apart when StubHub tested multiple models. One was understanding nuanced customer intent. The other was retrieving the relevant internal policies and context in real time.